# Recipe: migrate an advisor-only agent without turning on delegation

**Starting point.** A Claude Managed Agents (beta) agent has the `coordinator` type, consults an advisor model for guidance, and has no subagents. You want it on `multiagent_20261001`, still doing all the work itself. This applies outside Amazon Bedrock, which offers neither that type nor advisor models.

**Send one agent update with the full block:**

```json
{
  "multiagent": {
    "type": "multiagent_20261001",
    "subagents": { "type": "disabled" },
    "workflows": { "type": "disabled" },
    "advisor": { "type": "enabled", "model": "claude-opus-5-6" }
  }
}
```

**What each line does**

- `type` performs the move. Everything else has to travel in this same update, since it overwrites the previous `multiagent` block.
- `subagents` set to `{"type": "disabled"}` switches delegation off altogether.
- `workflows` is disabled so the agent can't start background workflow runs.
- `advisor` is stated again with the advisor's model. Skip it and the migrated agent has no advisor.

**A tempting variant that fails.** It may seem enough to leave `subagents` on and disable just `subagents.inline_agents`, the setting that lets the agent define subagents itself. With no agents listed, that request is answered with a 400 error.

**If the agent does have subagents.** Replace the `subagents` line and copy the entries over unchanged, because they keep their current form:

```json
"subagents": {
  "type": "enabled",
  "predefined_agents": [
    { "type": "agent", "id": "agent_01HqR2k7vXbZ9mNpL3wYcT" }
  ]
}
```

Leaving `predefined_agents` out of the migration produces an empty list, and the agent loses the subagents you had listed. In this variant `subagents.inline_agents` is enabled unless you also set it to `{"type": "disabled"}`.